Completing a purchase of Claude Pro takes four actions: clicking "Get Pro plan", deciding between monthly and annual billing, entering payment details, and confirming with "Subscribe". All of this starts on the upgrade page, claude.ai/upgrade, which you land on after clicking "Upgrade plan" in Settings > Billing. Only users physically located in a supported location can subscribe.